# How Claude Code sorts delivered environment variables

Server-managed settings let an Owner on Claude for Teams or Claude for Enterprise send configuration to Claude Code from the claude.ai console. That configuration can include an `env` block of environment variables. Some interactive sessions show a security approval dialog before applying sensitive settings, including sessions that fetch settings with an API key, `CLAUDE_CODE_OAUTH_TOKEN` or a Claude apps gateway sign-in. In those sessions, delivered variables fall into three groups.

**Applied without a prompt.** This group includes feature and command toggles, terminal UI and accessibility options, and numeric limits, budgets and timeouts. Model selection and behavior settings belong here too, for example `ANTHROPIC_MODEL`, `DISABLE_PROMPT_CACHING` and `CLAUDE_CODE_EFFORT_LEVEL`. So do context window and compaction settings such as `DISABLE_AUTO_COMPACT`, with `CLAUDE_CODE_DISABLE_1M_CONTEXT` as the exception.

**Prompted at any non-empty value.** Examples are a proxy or base-URL variable, `OTEL_EXPORTER_OTLP_ENDPOINT` and `CLAUDE_CODE_DISABLE_1M_CONTEXT`. The dialog lists each such variable by name, so the user can see precisely what the policy wants to set.

**Judged by the value.** Four privacy toggles work this way: `CLAUDE_CODE_DISABLE_NONESSENTIAL_TRAFFIC`, `DISABLE_ERROR_REPORTING`, `DISABLE_TELEMETRY` and `DO_NOT_TRACK`. A truthy value such as `1` or `true` can only switch off tracking, reporting or other nonessential traffic, and Claude Code applies it unprompted. Every other non-empty value brings up the dialog.

`API_FORCE_IDLE_TIMEOUT` follows the same pattern. When it is truthy, its only effect is to turn on the body idle timeout, so no approval is needed, while other non-empty values are put to the user. Versions of Claude Code before v2.1.248 showed the dialog for any non-empty value of this variable.